**A pile of completed PDF registration forms just came back. Can Claude total them up so I don't retype everything?**

Yes. Upload the completed forms to Claude and ask it to extract the data into an Excel spreadsheet, which gives you a quick overview of responses and cumulative totals. Describe the structure you want in the prompt:

```
Extract all the data from my completed registration forms and create an Excel spreadsheet with one row per attendee and columns for all form fields. Include a summary tab showing response distributions and totals.
```

This request covers two views of the data: individual answers, with a row for each attendee and a column for each form field, and a summary tab showing how the responses are distributed and what they add up to.